# Two routes to the Models methods

The Claude SDKs offer the methods that list and retrieve models in two places: a non-beta namespace and a beta namespace. With Claude API version `2026-10-21`, only the second one sends beta headers. The non-beta methods lose `betas` (`Betas` in C# and Go, `.addBeta()` in Java). The beta route is `client.beta.models`, spelled `client.Beta.Models` in C# and Go, `client.beta().models()` in Java and `$client->beta->models` in PHP. Its SDK methods return `BetaModelInfo`, while the non-beta ones return `ModelInfo`.

Some tools need only a short edit. On the command line, `ant models` commands no longer take `--beta`, so the listing becomes `ant beta:models list --beta "$BETA"`. In TypeScript, `Anthropic.ModelRetrieveParams` and `Anthropic.ModelListParams` have no `betas` property, and the call gains one word:

```typescript
const page = await client.beta.models.list({ betas: [beta] });
```

Go, C# and Java also change the parameter type. Go pairs `client.Beta.Models.List` with a differently named type, `anthropic.BetaModelListParams`, because `ModelGetParams` and `ModelListParams` have no `Betas` field. C# and Java reuse the names `ModelListParams` and `ModelRetrieveParams` from another location: `Anthropic.Models.Beta.Models` for C# and `com.anthropic.models.beta.models` for Java.

PHP has an additional consequence for calls that stay on the non-beta route. In `$client->models->list()` and `$client->models->retrieve()`, positional `workspaceID` and `requestOptions` arguments each shift one place earlier. A named `betas:` left on either method throws `Error: Unknown named parameter $betas`, and the corrected listing is `$client->beta->models->list(betas: [$beta])`.